`.AsAny()` and the `.AsFooVariant()` methods (where `FooVariant` stands for a variant's name) convert a response union in the Anthropic Go SDK into a specific variant. A response union, a value that can take one of several shapes, is represented as one flattened struct with all possible fields from each object variant. `.AsAny()`, on unions that have it, suits a type switch. In this illustration `animal` is a union of `Dog` and `Cat`:

```go
switch variant := animal.AsAny().(type) {
case Dog:
case Cat:
default:
	panic("unexpected type")
}
```